**Q: What promos does the content-strategy boutique example suggest?**

The retail boutique example for the content-strategy skill in Anthropic's Small Business plugin shows three offer types under "Recommended offers", written for a sample vintage clothing shop. The first is a multi-item bundle at a modest discount: a jacket, tee and belt sold as a styled outfit at a 5–10% bundle discount. The second is a flash sale on slower items in a slow month, set for mid-July at 15% off to build July traffic. The third is a free perk, in which the first buyer gets a free styling guide or cleaning cloth. These figures belong to the sample brief for that boutique.